**Stay on one Claude model or look across the lineup?**

Two moves are open to a developer repositioning a Claude API workload between cost and intelligence. The narrower move keeps the model fixed and tunes how much intelligence is traded for latency and cost, and it goes by the name effort. The wider move compares candidates such as Claude Haiku 5.5, Claude Sonnet 5.5, Claude Opus 5.5 and Claude Fable 5.2, and it is called model choice. For the wider move, Anthropic advises comparing on cost per completed task, not per token.